**The Twilio plugin for Claude: an overview**

The Twilio plugin is listed on the Claude marketplace at claude.com/marketplace/plugins/twilio, where its one-line summary reads: "Find the right Twilio API for SMS, voice AI agents, email and OTP." OTP stands for one-time password, and the plugin covers it as a way of verifying users.

Its purpose is to bring Twilio's docs and API specs into the place where a developer is working. A user can build SMS, voice, email and AI agent features with that material directly inside Claude and inside Claude Code.

**Breadth.** According to the marketplace listing, the plugin lets Claude find the right API, the parameters and code samples across 1,800+ Twilio endpoints. The user asks how to do something with Twilio, and Claude locates the matching API within that set.

**Access.** Two conditions define how the plugin operates. It needs no sign-in, and it only reads documentation. What it draws on is therefore Twilio's reference material: it helps a developer work out which API to call and with which parameters, while its own activity is limited to reading docs.

**Tools.** The plugin provides two tools, both prefixed with `twilio` and a double underscore:

- `twilio__search`
- `twilio__retrieve`

The listing page offers an "Add to Claude" link for adding the plugin.